Claude Code mods run in the order they load when several of them hook the same event. A mod is a TypeScript function attached to an event that Claude Code emits, such as a tool call. The first mod to load sees the event first and sees the result last. Anthropic says this ordering lets users stack mods from different authors.